Priya is a backend developer starting her first Zoom integration with Claude's help, and she wants to know which permissions her app must request before it can call particular Zoom endpoints. The Zoom plugin for Claude, kept in Anthropic's knowledge-work-plugins GitHub repository under `partner-built/zoom-plugin`, has a file for this: `skills/oauth/references/classic-scopes.md`. Its content comes from Zoom's developer docs at https://developers.zoom.us/docs/integrations/oauth-scopes/. An OAuth scope is a named permission that an app requests, and the file gives each Zoom classic scope a short description and, in most cases, a list of associated APIs. Scopes are grouped by category, including Zoom User, Zoom Video Management, ZoomCommerce and ZoomVirtualAgent. Priya can open the category that matches her feature, find the API she plans to call, and read off the scope above it.